Wanting to record how patients feel, get through daily tasks and think during a study, a nurse researcher is unsure which established questionnaires and scales to name. The clinical-trial-protocol skill in Anthropic's life-sciences repository lists example validated instruments for the efficacy assessments in protocol Section 8.1. For quality of life it names EQ-5D-5L, EORTC QLQ-C30 and SF-36. For functional assessment it names Karnofsky, ECOG and the Barthel Index, and for cognition, MMSE and MoCA. As imaging criteria, it gives RECIST v1.1 for solid tumors and Lugano for lymphoma. These are examples rather than a required set: the skill says to use whichever is appropriate for the indication, meaning the condition under study. If her trial involved lymphoma patients and imaging, Lugano would be the listed match.